**I figured an API key would let me skip IAM policy work on Claude Platform on AWS. Is that true?**

It isn't. A principal that authenticates with an API key needs everything a principal using SigV4 (AWS request signing) needs, and one action more.

The permissions shared with SigV4 for calling the API are:

- `aws-external-anthropic:CreateInference` on your workspace
- `sts:GetWebIdentityToken`
- `sts:TagGetWebIdentityToken`

API key authentication adds `aws-external-anthropic:CallWithBearerToken`. Grant that action to the principals that should be allowed to use API keys.

If you get a 403 `permission_error` that names either STS action, grant both STS actions to the IAM principal named in the error message.